Searching the Compliance API activity feed for downloads of plugins that the organization itself owns will turn up nothing, because those downloads are not recorded. The `claude_plugin_archive_accessed` event, when it is written at all, concerns archives taken from members' personal plugin marketplaces. This split applies to archives fetched with Download Plugin Version Archive, the endpoint in Anthropic's Plugins API that serves a plugin version's `.zip` file to Claude Enterprise organizations.